**If I run `initiate` from the equity-research plugin without naming a company, it'll just ask me which one, right?**

Right. The `initiate` command in the equity-research plugin of Anthropic's anthropics/financial-services repository, which creates an initiating coverage report, takes a company ticker as its argument. Its frontmatter shows the hint `argument-hint: "[company ticker]"`. The command's instructions to Claude cover both cases:

```text
If a ticker is provided, use it. Otherwise ask the user which company to initiate on.
```

When a ticker is supplied, Claude is told to use it for the report. When it is left out, Claude is told to ask the user which company to initiate on. The same command directs Claude to load the `initiating-coverage` skill and begin the 5-task workflow for the report.